Players of a mobile trivia game complain that hints take too long to appear, and the monthly bill for generating them with Claude is higher than planned. The hints themselves are good. The developer has been shaving words from the prompt for a week and has little to show for it.

Both complaints concern latency, meaning how long a response takes, and cost. Anthropic's prompt engineering guidance names these two as criteria that can sometimes be improved more easily by choosing a different model than by reworking the prompt. Prompt engineering is aimed at criteria that the prompt controls, and it is not the best fix for every failing test.

A sensible next step is to try another Claude model on the same hint requests. Since a switch only sometimes helps, the developer should measure speed, spend and hint quality against the game's success criteria.